A wedding-planning tool has had Claude produce a seating file for a reception, and the Ruby app now holds that generated file's ID in `file_id`. The couple's planner needs a copy in the event's folder on the server.

The Files API handles this with `download`, available on `client.files` in the Anthropic Ruby SDK 1.64.0 or later without a beta header. Call `client.files.download(file_id)`, call `.read` on the result to get the contents, and write them out with Ruby's `File.binwrite`.

```ruby
path = "events/reception-42/seating.csv"
File.binwrite(path, client.files.download(file_id).read)
```

There is one caution about the destination. The developer should choose `path`, as this app does from its own folder layout and event number, instead of saving under the name that the generated file carries.